**How to apply to become an Enterprise Frontier Safeguards platform on Amazon Bedrock**

These steps are for companies that serve Claude to their own customers through Amazon Bedrock and want to offer them Anthropic's Enterprise Frontier Safeguards (EFS). The commands use the AWS CLI.

**1. Enable outbound identity federation.** This setting lets AWS confirm to Anthropic that the account is yours.

```bash
aws iam enable-outbound-web-identity-federation
```

**2. Start the application.**

```bash
aws bedrock start-trusted-access-program-account-application \
  --program-identifier anthropic-efs-platform \
  --region us-east-1
```

**3. Open the portal link.** Copy `applicationToken` out of the response and put it in the URL below. You have one hour to open the link, and you should handle it as a secret.

```text
https://portal.anthropic.com/partner-login/aws#applicationToken=<application token>
```

**4. Finish in the Verification Portal.** Sign in to the Anthropic organization that will hold your user profiles, the records that identify each of your customers to Anthropic. Link the AWS account, apply to be a platform, and accept the EFS terms for customer use. Check the organization before linking, because you cannot undo the link between an AWS account and an Anthropic organization yourself.

**5. Wait for Anthropic's review.** Check the result with this command. A status of `eligible` means the application is approved.

```bash
aws bedrock get-trusted-access-program \
  --program-identifier anthropic-efs-platform \
  --region us-east-1
```

Approval does not finish the setup. You still need to turn off EFS and Enterprise Data Controls at the account level and then enroll the account in the platform program.